The back end of a multiplayer strategy game is written in Rust, and its developer wants Claude to play a quartermaster who looks up inventories. A colleague has described a helper that executes Claude's function calls and keeps the conversation going automatically, but a search of the Rust SDK turns up nothing like it.

That helper is the tool runner, a beta feature of the Python, TypeScript, C#, Go, Java, PHP, and Ruby SDKs. The Rust SDK doesn't have one. Rust code uses the manual tool-use loop instead, in which the application handles tool calls, tool results, and conversation management itself: it runs the inventory lookup when Claude asks for it, sends the result back, and repeats until Claude gives its answer. The manual loop is also the recommended route in any language for human-in-the-loop approval, custom logging, or conditional execution.